A hotel concierge bot is moving from the Claude API to Amazon Bedrock. Its one-reply notes worked before the move; now requests to Claude Opus 5.6 come back with:

```text
messages.3.clear_at: Extra inputs are not permitted
```

This is the error returned when `clear_at` is used without its beta flag. The field creates turn-scoped system messages, which render until the next user message, and it is in beta. Normally the flag `mid-conversation-system-clear-at-2026-08-21` goes in the `anthropic-beta` header; the Python SDK takes it as `betas=["mid-conversation-system-clear-at-2026-08-21"]` on `client.beta.messages.create`. The InvokeModel API on Amazon Bedrock (`bedrock-runtime`) reads it from the request body instead, in the `anthropic_beta` array:

```json
{ "anthropic_beta": ["mid-conversation-system-clear-at-2026-08-21"] }
```

On `bedrock-runtime`, mid-conversation system messages are available through InvokeModel only, not through Converse.